`~/.config/zoomus.conf` is the file that holds the PulseAudio configuration for the Zoom Video SDK for Linux, which the Zoom plugin's `video-sdk/linux` skill calls critical for audio. It contains two lines: `[General]`, followed by `system.audio.type=default`. The skill's setup commands write the file and also create the log directory `~/.zoom/logs`.

```bash
# PulseAudio configuration (CRITICAL for audio)
mkdir -p ~/.config
echo "[General]" > ~/.config/zoomus.conf
echo "system.audio.type=default" >> ~/.config/zoomus.conf

# Log directory
mkdir -p ~/.zoom/logs
```